**Who can link, while a live Linked billing app's change awaits approval**

**Who can link** is the Claude Console setting that shows who may connect an organization to a Linked billing app (Claude Platform OAuth, beta). From the moment a live app's change goes to review until Anthropic approves it, the setting returns to **Test users only**. The **Test users** list is displayed again with its earlier members, and people can be added or removed. Organizations already linked keep their monthly spend cap setting, even one above $50 USD or no cap.